No web access and `auto` permissions together make a common setup for a coding agent in Claude Managed Agents. The `auto` policy carries an obligation: calls may pause, and the application's event loop replies `deny` on unattended runs rather than ever granting `allow` across the board. With the PHP SDK at 1.0.0 or later, both settings nest inside one item of the agent's `tools` array, built by `BetaManagedAgentsAgentToolset20260401Params::with()`. All five classes come from the `Anthropic\Beta\Agents` namespace.

```php
$tools = [
    BetaManagedAgentsAgentToolset20260401Params::with(
        defaultConfig: BetaManagedAgentsAgentToolsetDefaultConfigParams::with(
            permissionPolicy: BetaManagedAgentsAutoPolicy::with(),
        ),
        configs: [
            BetaManagedAgentsWebFetchToolConfigParams::with(enabled: false),
            BetaManagedAgentsWebSearchToolConfigParams::with(enabled: false),
        ],
    ),
];
```